**`image_dimensions_too_large_error`**

In the Claude API's beta Managed Agents sessions, `image_dimensions_too_large_error` is a `session.error` type meaning that the agent went on without an image because the image's width or height is over the limit. The limit is not fixed across requests: it is lower on a model request with many images. The error object includes `event_id`, `content_index`, `message` and `retry_status`.